**Questions and answers on research gaps and citation confidence in the launch-review skill**

These answers concern the launch-review skill in the product-legal plugin of Anthropic's claude-for-legal repository.

*What happens if Westlaw or another configured tool finds almost nothing?*
Under the "No silent supplement" rule, Claude is told to report what turned up and stop. The rule applies when a query to Westlaw, CourtListener, regulator sites or a firm platform yields few or no results for a regime, enforcement precedent or regulator guidance.

*May Claude use the web or its own knowledge to close the gap?*
It may not do so without asking. The prescribed message begins: "The search returned [N] results from [tool]. Coverage appears thin for [regime / topic]." Four choices follow: a broader query, a different research tool, a web search, or flagging the point as unverified and stopping. Web results are tagged `[web search — verify]` and should be checked against the issuing authority before they are relied on.

*Who decides whether weaker sources are acceptable?*
A lawyer does.

*Can a citation marked `[settled]` go unchecked?*
No. That tag marks stable, well-known statutory and regulatory references recalled from model knowledge and unlikely to have changed, with FTC Act § 5, GDPR Art. 33 and CCPA § 1798.100 as examples. Verification is still due before one is used to clear a launch, though its priority is lower.

*How do `[verify]` and `[verify-pinpoint]` differ?*
`[verify]` covers model-knowledge citations that are real but need checking, namely specific implementing regulations, agency guidance, enforcement actions, case holdings, thresholds, effective dates and post-2023 amendments. `[verify-pinpoint]` covers specific subsection letters, volume/page numbers and paragraph numbers, which the skill says carry the highest fabrication risk and should always be verified against a primary source.